Halfway through swapping a credential on the Docker Compose host behind a bakery chain's ingredient-ordering assistant, a developer can't tell whether to keep retrying or back out.

She is replacing an MCP tunnel connect token in Claude Enterprise. The tunnel client reads that token at startup, so she launched a second client (`$NEW`) next to the old one (`$OLD`). This command removes the old client only if the new one has authenticated:

```bash
sleep 5; docker logs "${NEW:?}" 2>&1 | grep "at capacity" ||
  { docker logs "$NEW" 2>&1 | grep "relay authenticated" && docker stop "$OLD" && docker rm "$OLD"; }
```

Its output settles the question. `relay authenticated` means continue, and one blank result means run it again. A second blank result, or `at capacity`, means she should start recovery. The first recovery step is removing the second tunnel client, and she does it in the shell where she ran the switch.